**The show pane bar**

The **show pane** button belongs to a one-row bar that the code-modernization plugin for Claude Code draws above the prompt whenever its live progress pane is not on screen. That happens in two cases: the user has hidden the pane, or the pane is held back because the terminal is narrower than 144 columns. Besides the button, the row says where the workspace stands. Pressing **show pane** seats the pane at any terminal width, including widths below 144 columns.